Claude-issued auth (beta), an identity source in Enterprise-managed auth for Claude Team and Enterprise plans, has Claude sign the sign-in for current members of the organization. At the admin's instruction, Anthropic sends each member's email address and a unique identifier to the connector, which a third party operates. Claude checks organization membership only. It does not check single sign-on (SSO), multi-factor authentication (MFA) or the connector's own sign-in rules.